**How to get started with the Claude for Financial Advisors plugin**

Anthropic's Claude for Financial Advisors plugin combines two components: connectors, which give Claude access to a firm's providers, and skills, which use that information for particular tasks.

1. **Install the plugin.** Advisor skills and connectors come bundled in a single install.

2. **Pick providers in guided setup.** The plugin works with Addepar, BlackRock, Charles Schwab, Envestnet, iCapital, Orion, Wealthbox, Wealth.com and Zocks. Advisors choose which of these to connect.

3. **Use Advisor onboarding for new advisors.** This skill connects the firm's tools and runs the first meeting prep automatically. According to Anthropic, it helps a new advisor be productive on day one instead of week three.

4. **Learn the eight skills.** They are Advisor onboarding, Alternative investments brief, Compliance and AI policy, Estate and tax brief, Portfolio rebalance review, Post-meeting notes and follow-up, Pre-meeting prep, and Prospect intake. Each one supports a specific moment in an advisor's day and routes to tools that the firm already uses.

5. **Match connections to the skills you need.** Alternative investments brief shows how the two components relate. It pulls a household's alternative investments from iCapital or Addepar, both among the providers offered at setup, and produces a meeting-ready summary displayed alongside the rest of the portfolio. The summary takes the place of reconciling separate statements by hand.

6. **Decide whether to customize.** A firm can adopt the skills as is from Anthropic's Claude for financial advisors skill repository, or adapt them to its own workflows, service model and house style.